**I logged `message._request_id` from Python on Claude Platform on AWS, and now I want to look the call up in CloudTrail. Is that enough?**

No, CloudTrail lookups take a different ID. A response from Claude Platform on AWS carries two request IDs. The primary one is the AWS request ID in the `x-amzn-requestid` header, and it is the one indexed in CloudTrail. The secondary one is the Anthropic request ID in the `request-id` header, which `_request_id` gives you and which belongs in Anthropic support tickets. To capture the AWS ID, use the SDK's raw-response accessor, `with_raw_response` in Python, and read `x-amzn-requestid`. Logging both IDs covers both uses.